`configs` is an option of the computer toolset (`computer_toolset_20260801`) in the Anthropic TypeScript SDK's beta helpers. The toolset gives the model a family of desktop tools such as `screenshot`, `left_click` and `zoom`, and `configs` switches an individual one off: key the object by tool name and set `enabled: false`. Options go to the constructor of your `BetaAbstractComputerToolset20260801` subclass, called `MyDesktop` here, with `backend` and `confirm` supplied by your own code.

```ts
const desktop = new MyDesktop(backend, {
  confirm,
  configs: { zoom: { enabled: false } },
});
```